Anthropic's guide "Zero Trust for AI agents" calls configuration integrity one of the more straightforward controls to implement, because most organizations already have the building blocks. Version control, code review and CI/CD pipelines apply to agent configurations the same way they apply to application code. The guide says the key is using the same rigor, since a modified configuration can be just as damaging as a code vulnerability but is often easier to exploit.